**Q: Our gateway logs show Claude Code sending a request three times after a 400, and the last copy is missing earlier thinking content. What is going on, and can I stop it?**

That pattern matches a built-in retry. Except on a direct connection to the Claude API, Claude Code can retry a request twice after a `400` or `422` that it doesn't recognize. The first retry repeats the request unchanged. The second leaves out the thinking blocks from earlier turns.

To turn off both retries, set `CLAUDE_CODE_DISABLE_REPLAYED_THINKING_PROBE` to `1`:

```bash
export CLAUDE_CODE_DISABLE_REPLAYED_THINKING_PROBE=1
claude
```

The variable requires Claude Code v2.1.334 or later.